# Triage rules: does this workload belong in an EFS workspace?

Enterprise Frontier Safeguards (EFS), in beta, is Zero Data Retention (ZDR) for eligible organizations that use Claude's most capable models. It pairs customer-owned storage, which receives Sealed Safety Data, with review of Safety Cases by the organization's own staff. Apply these rules in order to each Claude Platform workload.

**Rule 1. If the workload contains protected health information (PHI), keep it out.** EFS is not HIPAA-eligible, and your Business Associate Agreement (BAA) doesn't extend to it.

**Rule 2. If the workload consists of Messages API requests, EFS covers them.** The condition is that the workspace is configured for EFS, and the model makes no difference. Data that Claude Platform features store for their own use is excluded from this coverage.

**Rule 3. If the workload uses the Batch API, check availability first.** Some organizations can't run batches in an EFS workspace. For those that can, batches fall outside ZDR: for up to 29 days, Anthropic stores the prompts and responses somewhere other than your bucket. Whether or not batches are available to you, sending the requests one by one through the Messages API remains possible.

**Rule 4. If only part of the workload should use EFS, divide it across workspaces.** No workspace can apply EFS to certain models and exempt the rest. Create separate workspaces, then direct each request to the intended one by API key or workspace ID.